The Claude Fable and Claude Mythos models fall into two groups by base input and output price, quoted in USD per million tokens (MTok). Version 5.2 of each, Claude Fable 5.2 and Claude Mythos 5.2, costs $8 for base input and $40 for output. The other four, Claude Fable 5.1, Claude Mythos 5.1, Claude Fable 5 and Claude Mythos 5, cost $10 for base input and $50 for output. All three Mythos versions are listed as limited availability.